`ANTHROPIC_API_KEY` heads the lookup order that the Claude API Python SDK v2 and TypeScript SDK v1 follow when code supplies no credential. After it come `ANTHROPIC_AUTH_TOKEN`, the profile named by `ANTHROPIC_PROFILE`, the workload identity federation variables, and the active profile on disk, meaning the one that the `active_config` file names or else `default`. Only the first that is set gets used. Having both of the first two set produces one logged warning. A credential passed in code bypasses the lookup entirely.